`expiresAt` is the property of a Claude Files API file object in the Anthropic PHP SDK that tells when the file expires. It is `null` for a file with no expiry. Use `$client->files` without a beta header (SDK 0.43.0 or later), because requests that still send `files-api-2025-04-14` get the field back only when an expiry is set. With `$temporary` as the result of an upload, the nullsafe operator handles the `null` case:

```php
echo $temporary->expiresAt?->format(DATE_ATOM), "\n";
```